`NameError: name 'Request' is not defined` is all a tool-rental company's Python script prints when its developer tries to send two test prompts to Claude together for later processing. The Message Batches API is the right feature for that job, but the Python SDK keeps its two helper types in separate modules. `Request` lives in `anthropic.types.messages.batch_create_params`, while `MessageCreateParamsNonStreaming` lives in `anthropic.types.message_create_params`. With both imported, `client.messages.batches.create` takes one `Request` per prompt, each with a unique `custom_id` and ordinary Messages API parameters, and the pair is processed asynchronously.

```python
import anthropic
from anthropic.types.message_create_params import MessageCreateParamsNonStreaming
from anthropic.types.messages.batch_create_params import Request

client = anthropic.Anthropic()

message_batch = client.messages.batches.create(
    requests=[
        Request(
            custom_id="my-first-request",
            params=MessageCreateParamsNonStreaming(
                model="claude-opus-5-6",
                max_tokens=1024,
                messages=[{"role": "user", "content": "Hello, world"}],
            ),
        ),
        Request(
            custom_id="my-second-request",
            params=MessageCreateParamsNonStreaming(
                model="claude-opus-5-6",
                max_tokens=1024,
                messages=[{"role": "user", "content": "Hi again, friend"}],
            ),
        ),
    ]
)

print(message_batch)
```